Check's server for Claude has five uses named in its Claude marketplace listing. It is used to onboard businesses and workers, to run and approve payrolls, to generate audit and census reports, to configure benefits and deductions, and to create embeddable component links. These tasks go through the Check Payroll API, which the server connects to Claude.